**Our support tool should show agents the details of a ban on a Claude API user profile. Which columns can I fill in?**

Five. Retrieve the profile with `GET /v1/user_profiles/{id}` and read `enforcement_actions`, the list of restrictions and bans that are open on it. Every entry has:

| Field | Content |
| --- | --- |
| `id` | The action's ID, which starts with `enac_` |
| `type` | `restriction` or `ban` |
| `reason` | The reason for the action |
| `opened_at` | The time the action opened |
| `expires_at` | A time, or `null` |

Make the expiry column tolerate `null`. The list covers open actions only, so a resolved one drops out of it. Requests that carry `user-profiles-2026-09-04` or an earlier user profiles beta in `anthropic-beta` don't return the list at all.